**Lightfield plugin for Claude: how many tools, and what are they called?**

There are five. The Claude marketplace listing for Lightfield, a CRM (customer relationship management system), names these tools:

- `get_current_user`
- `get_lightfield_api_details`
- `read_from_lightfield`
- `search_lightfield_api_docs`
- `write_to_lightfield`

Individual record types don't get their own tools in that set, so none is named for accounts, contacts, opportunities, notes, tasks or lists, although the plugin can search, create and update all six. You work with those records by asking Claude in natural language.